**Tool reference: Customer.io connector**

Claude works with Customer.io through nine tools exposed by the Customer.io connector in the Claude marketplace. In alphabetical order they are:

```
cio_auth_status
cio_delete_api
cio_feedback
cio_prime
cio_read_api
cio_schema
cio_skills_list
cio_skills_read
cio_write_api
```

*Operation tools.* Three of the nine divide the work by type of operation. Reads go through `cio_read_api`, writes through `cio_write_api`, and deletes through `cio_delete_api`. Because the three are separate tools, a user can approve each kind of operation on its own. Deletes carry an extra rule in Claude's apps: every delete needs the user's approval, and that approval can't be set to always allow.

*Guidance tools.* Another three help Claude with complex work. The connector keeps skills current on the server, and Claude reaches them with `cio_skills_list` and `cio_skills_read`. Schema lookup is handled by `cio_schema`. The listing names automation wiring, segment conditions, and email design as examples of the work that skills and schema lookup guide Claude through, and it says that this guidance is scoped to the plan of the user's account.

*Remaining tools.* The list is completed by `cio_auth_status`, `cio_feedback`, and `cio_prime`.